A QA lead, Noor, wants to see Claude Code configuration with her personal and repository settings left out. She has been temporarily moving settings files elsewhere, running a check and moving them back.

`resolveSettings()` in the TypeScript Agent SDK has an option for this. The function, which is alpha and may change before stabilization, resolves effective settings without spawning the Claude CLI. Its `options.settingSources` field is a `SettingSource[]` that chooses which filesystem sources to load, and the default is all sources. Passing `[]` skips user, project and local settings.

```typescript
import { resolveSettings } from "@anthropic-ai/claude-agent-sdk";

const none = await resolveSettings({ settingSources: [] });
const projectOnly = await resolveSettings({
  cwd: "/path/to/project",
  settingSources: ["project"],
});
```

Endpoint-managed policy loads independently of this option. On a managed laptop, Noor's result with `[]` can therefore still contain settings from that policy.